**My MCP client is just a desktop app with no backend at all. If I want to use a URL as my OAuth client ID, do I suddenly need web hosting?**

You need a small amount. Under SEP-991, the Model Context Protocol proposal created 2025-07-07, OAuth Client ID Metadata Documents require the client to serve a metadata file at an HTTPS URL, and that URL acts as its client ID. The proposal listed this as a risk, particularly for local clients, because without the mechanism a client could be nothing more than a desktop application. It expected the cost to be low: the file is static JSON, and most known clients already have a webpage that advertises the app or offers downloads.